Two admins at a translation-memory service open the same Claude Console dialog to connect agents to a private glossary MCP server. One sees a switch for automatic credentials, and the other sees a notice in that spot.

They are creating an MCP tunnel, a research preview feature of Claude Platform, and the difference comes from permissions. The **Set up programmatic access** toggle appears only if your role can manage federation rules, and it is off by default. Without that permission, the Console shows a notice and the tunnel stack uses the manual flow. The rest of the create flow is the same either way.

The admin who sees the toggle turns it on to reveal a **Federation rule** picker. There she selects an existing rule with the `workspace:manage_tunnels` scope, or clicks **Create federation rule** to create one inline. Programmatic access relies on Workload Identity Federation and also needs a registered OIDC issuer.